A privacy counsel at a software company set up her AI legal assistant months ago with a long question-and-answer session. Now one detail in her saved settings is out of date, and she wants neither to repeat the session nor to open a configuration file herself.

The privacy-legal plugin in Anthropic's GitHub repository anthropics/claude-for-legal has a skill for this, called `customize`. It changes one thing in the privacy practice profile without re-running the whole cold-start interview (the first-run setup in which the plugin learns the team's positions) and without hand-editing YAML.

She runs it as a slash command. Its argument is either a section name or a description of what she wants to change:

```
/privacy-legal:customize [section name, or describe what you want to change]
```

She could, for instance, name the DPA playbook section or describe a new escalation contact.